**Our server's inference credential is only allowed to call the one model our agents use. Enough for risk detection on self-hosted Claude Managed Agents?**

It's enough only if that credential can also call Claude Haiku 5.5. Risk detection, the console feature that reviews the agents you choose, requires that the server's inference credential be able to call `claude-haiku-5-5` at your inference provider. Whatever model your agents run on, confirm that access before you turn the feature on. The risk detection availability details list what each provider needs. Two more prerequisites apply: a server release that includes risk detection, and the `admin` role for the person who enables it.